`--drain-grace-sec <n>` (variable `SELF_HOSTED_RUNNER_DRAIN_GRACE_MS`, in milliseconds) decides when a Claude Code self-hosted runner exits after its active sessions finish. It applies until the runner gets a shutdown signal or reaches its retire time. At the default `0`, the runner exits immediately without polling for more. A positive value keeps it re-polling the locked owner's queue for that many seconds first, which costs per-session container isolation. Once a first signal has been deferred with `--defer-shutdown-max-min`, the setting stops mattering: the runner exits as soon as it holds no sessions. Self-hosted environments are in public beta on Team and Enterprise plans.